A board-game shop's assistant shows a "checking stock…" bubble whenever its inventory tool is called. When a script in the sandbox checks sixty titles in a loop, shoppers see sixty bubbles. The developer has been guessing at the origin of each call from its timing.

The Claude API reports the origin outright. Each `tool_use` block in the response includes a `caller` field identifying which caller called the tool, so the app can separate the model's direct calls from those made by sandboxed code and show bubbles for the direct ones only.

Match on the right string. The shop's requests declare the code execution tool as `code_execution_20260521`, yet response blocks always tag that caller as `code_execution_20260120`, regardless of the declared version. A check that looks for `code_execution_20260521` would miss every scripted call.